Suppose a JSON body parameter of the Claude API is documented, but the value a Java developer wants to send is not, or the Anthropic Java SDK doesn't support it. The parameter's usual builder method can still carry that value when it is wrapped in `com.anthropic.core.JsonValue`. For illustration, the following builder call substitutes a single string for the documented list of stop sequences:

```java
.stopSequences(JsonValue.from("STOP"))
```

Exceptions on Messages requests are `model`, `maxTokens` and non-null `thinking`.